A new systems administrator at a logistics company has been asked to change a setting for the desktop Claude app. He is signed in to claude.ai and can't tell which page holds it. His company configures Claude Desktop on third-party (3P) from the Enterprise Admin Console, the browser-based place where administrators edit the app's configuration.

He should open **Organization settings** on claude.ai and go to the **Desktop 3P** section. Each field in that section sets one of the documented configuration keys, the same keys that configure Claude Desktop on 3P in every kind of deployment. He finds the field for the key he was asked to change and enters the value there. Some keys can't be set from the console, including those that Anthropic fills in from the organization's settings, such as its name.